The bookkeeper for a small jewelry business keeps a list of every outside service that the owner's tools reach. When the owner says she wants to add a Claude plugin for watching rival Etsy shops, he asks which service it talks to and at what address.

The plugin is Competitor Shop Tracker for Etsy, listed in the Claude marketplace. Its list of what's included names one connector, the part of the plugin that connects to an outside service. That connector is called Makebox, and it connects to `mcp.makebox.ai`.

So the entry in the bookkeeper's list is Makebox, at `mcp.makebox.ai`. The rest of what the plugin includes is six skills for tasks such as comparing shops, comparing prices and finding missing tags.